**Q: How does `pr_review_crew` confirm a reported bug?**

Code makes that decision in the Claude Cookbooks `pr_review_crew` recipe, "Unblocking code review with the Claude Agent SDK". A fresh session, separate from the agent that found the bugs, writes the failing tests. The recipe's own code then runs each test twice on both versions, meaning the pull request's code and the code from before the pull request. Finally, a rule written in code makes the call on whether the bug is proven. The agent's part in this step is writing the tests, and only a proven bug goes on to the patcher.